**Splitting a multiagent bill between orchestrator and workers**

To see how much the planning model cost and how much the delegated workers cost in a Managed Agents session, group the session's threads by whether they have a parent. No parent means the primary thread, which is the orchestrator. Everything else is a worker, and for a solo-agent session that group sums to zero because no child threads exist. The Python SDK's beta call for this is `client.beta.sessions.threads.list`.

```python
threads = list(client.beta.sessions.threads.list(session_id, betas=BETAS))
orchestrator_cents = sum(float(t.usage.list_cost.amount) for t in threads if t.parent_thread_id is None)
worker_cents = sum(float(t.usage.list_cost.amount) for t in threads if t.parent_thread_id is not None)
```